**Seed directories and local-path marketplaces: no install needed**

A seed directory and a marketplace added from a local path are two exceptions to a Claude Code default, under which a plugin enabled only in the project's `.claude/settings.json` needs an install before it loads at session start. When the plugin is in a seed directory, you have nothing to run. When a marketplace you added from a local path lists the plugin by a relative path, there is also nothing to run, because the plugin loads at session start.